**One endpoint in our Ruby app calls Claude and should give up fast, but the rest of the app can keep a looser limit. Is that possible without two clients?**

Yes. The Anthropic Ruby SDK accepts a `timeout` option, in seconds, at two levels. On `Anthropic::Client.new` it sets the default for all requests, and inside `request_options` it applies to a single call:

```ruby
anthropic = Anthropic::Client.new(timeout: 20) # 20 seconds for every request

anthropic.messages.create(
  max_tokens: 1024,
  messages: [{role: "user", content: "Summarize this ticket."}],
  model: :"claude-opus-5-6",
  request_options: {timeout: 5} # 5 seconds for this call
)
```

If you set neither, non-streaming requests time out after 10 minutes. Timed-out requests are retried by default, and a `timeout` set at either level also ends any stream that runs longer than that value.